**Which Managed Agents values does Terraform deliberately *not* remember?** *I know state holds prompts and memory. I'd like the list of exceptions for the Anthropic provider before I add a deployment that uses a GitHub repo.*

Two kinds of value are the exceptions: vault credential secrets, and a deployment's GitHub repository token. Both are write-only arguments, so Terraform sends them to the API but never stores them in state or plans. Your repository token is covered.

Because no copy is kept, Terraform can't tell when a write-only value changes. Each such argument has a companion `_wo_version` argument, and you change that companion to send a new value.

System prompts, custom tool schemas, memory content and skill files written as `content` do land in state as plain text.